An eleventh AWS account can't be linked to your Anthropic organization under the default allowance, which is 10 on each cloud. The count isn't always yours alone, because organizations linked together in the Verification Portal draw on a shared total. A separate rule keeps any AWS account, Google Cloud project, or Azure subscription tied to a single organization at a time. These are the limits for linked cloud accounts on Claude Platform, and exceeding the count brings up the message "Account limit reached".